**Q: We already triaged this feature and reviewed the vendor's DPA with the privacy-legal plugin. Will the PIA skill use that work?**

It is written to. Before drafting a new Privacy Impact Assessment (PIA), the `pia-generation` skill in anthropics/claude-for-legal scans the outputs folder for prior work on the same feature, processing activity or counterparty. It looks for three kinds. Results from `use-case-triage` supply the risk rating, mandatory conditions and called-out concerns, which serve as the PIA's entry point. Earlier `pia-generation` outputs on the same or an overlapping activity are picked up for reconciliation. Outputs from `dpa-review` for vendors in scope inform the analysis of subprocessor, cross-border and retention risk. Any prior output found is cited in the new PIA.